**Q: Our MCP server moved from a fixed bearer token to OAuth. I figured I'd update the vault credential in the Claude API and switch its type to `mcp_oauth`. Will that work?**

It won't, because a vault credential's type can't be changed. When you call the beta Update a Credential endpoint (`POST /v1/vaults/{vault_id}/credentials/{credential_id}`) with an `auth` object, its `type` must match the type that the credential already has. Three values exist: `"mcp_oauth"` for an MCP OAuth credential, `"static_bearer"` for a static bearer token credential and `"environment_variable"` for an environment variable credential. Your credential is a static bearer one, so any `auth` you send for it has to say `"type": "static_bearer"`. The update endpoint offers no way to convert it to OAuth.